The Canvas team at a university emails Raj to say that their half of the Claude connection is finished: the key exists and the app is installed. Raj administers the university's Claude for Education account and needs to know where his half begins.

The Claude LTI, the LTI 1.3 integration with Canvas LMS, also has to be turned on from the Claude side. Raj signs in to Claude for Education as an administrator and navigates to **Organization settings > Connectors**, at https://claude.ai/admin-settings/connectors. He finds **Canvas** there and clicks "Enable." A settings modal then pops up and asks for the information required to enable the integration, namely the Canvas Domain, Client ID and Deployment ID.